Any 2xx response acknowledges a Claude Managed Agents webhook delivery, meaning the HTTPS POST that Anthropic makes to a registered endpoint when a resource changes state. No particular success code is singled out, so 200, 202 and 204 all serve. A Python Flask handler might finish with an empty body and status 204, both for a newly processed event and for a retry that it has already seen:

```python
return "", 204
```